The sentence "Get the current weather for a given location." does real work in a Claude Messages API request. Attached to a custom tool named `get_weather`, it tells Claude what the tool can do. Claude determines when to make a call from two things: what the user asked for, and this statement of the tool's capability. The field that holds the sentence in a tool definition, in Python as a dictionary entry, is `description`:

```python
"description": "Get the current weather for a given location.",
```